**Listing identities, apps and assets in Reco through Claude**

To see identities, accounts and groups in a Reco tenant, Claude can call `list_identities`, `list_accounts` and `list_groups`. On the application side the tools are `list_apps`, `list_app_instances`, `list_apps_comments`, `list_saas_to_saas`, `list_ai_agents` and `list_integrations`. Devices, files, IP addresses and external business units are reached with `list_devices`, `list_files`, `list_ip_addresses` and `list_external_business_units`. All thirteen come with the Reco connector, the Claude marketplace entry for Reco's MCP (Model Context Protocol) server.